An administrator at a publishing firm, Grace, searches her runner configuration for the word "telemetry," finds `CLAUDE_CODE_ENABLE_TELEMETRY`, and removes it. She expects that sessions will now stop reporting to Anthropic.

The variable has nothing to do with that. `CLAUDE_CODE_ENABLE_TELEMETRY` turns on Claude Code's OpenTelemetry export to a collector the company runs itself, and it has no control over Anthropic's analytics.

In a Claude Code self-hosted environment, in public beta on Team and Enterprise plans, sessions send operational telemetry to Anthropic unless it is turned off. The control Grace is looking for is one of the general ones, such as `DISABLE_TELEMETRY`, set on the runner, which is the process that executes Claude Code cloud sessions on her hosts.